**I'm using Claude Code embedded inside another platform. I added `ANTHROPIC_BASE_URL` and my own `ANTHROPIC_API_KEY` to my settings file, and nothing changed. Is my JSON broken?**

Your JSON may be fine, because the host could be managing routing. Platforms that embed Claude Code and handle model provider routing on its behalf set the environment variable `CLAUDE_CODE_PROVIDER_MANAGED_BY_HOST`. With it set, Claude Code disregards provider-selection, endpoint, and authentication variables found in settings files. `CLAUDE_CODE_USE_BEDROCK`, `ANTHROPIC_BASE_URL`, and `ANTHROPIC_API_KEY` are examples of what gets ignored. This is deliberate: it keeps user settings from overriding the routing that the host has chosen. The variable is the host platform's to set, so provider, endpoint, and authentication changes belong on the host's side and not in your `settings.json`.